**Questions and answers about plan mode in Claude Code**

*How is plan mode turned on?*
Press Shift + Tab, repeating until "plan mode on" appears in the status bar. In this mode Claude Code gathers information and cannot edit files.

*What does a plan mode prompt look like?*
One example names the change and lists what needs working out: "I need to add WebP conversion to our image upload pipeline. Figure out where in the pipeline it should happen, whether we need new dependencies, and how to approach it." In response, Claude reads the files that matter, performs some web searches, and returns a plan of action.

*Is plan mode required just to get an overview of a codebase?*
It is not. The explore subagent runs outside plan mode too, and it suits a person who wants a general summary and has no intention of making changes afterward.

*Does plan mode still matter once the code is written?*
It does. Claude tries its best to troubleshoot before calling an approved plan finished, but a person will sometimes need to intervene. Because the work began in plan mode, the context of how the results came about is on hand after execution, and it helps steer what Claude decides next.

*What else cuts down on back and forth while the plan is carried out?*
Tools that help Claude complete its goals remove much of it. For web UI work, install the Claude in Chrome extension, which allows Claude Code to control a browser tab and test the interface directly.